Mei runs IT alone for a design studio and dreads clicking through a dozen Entra portal screens just so Claude can read staff calendars and files.

For the local Microsoft 365 connector in Claude Desktop on 3P, which calls Microsoft from each user's device, she can register the required Entra app with a single command. The Enterprise Admin Console shows that command, and so does the in-app configuration window in Claude Desktop 20.24353.0 or later.

She starts the connector's entry by adding a server and choosing **Microsoft 365** under **Built-in servers**, then sets **Tenant ID**, **Access**, and **Azure cloud**. Under **Client ID** she opens **Create the Microsoft Entra app with a command** and runs it in Azure Cloud Shell (Bash) as a Microsoft Entra administrator. A Conditional Access policy blocking the device-code flow remains a separate step.